A vinyl record shop is automating its catalog-blurb writer and hits a chicken-and-egg problem: the pipeline can't sign in until its machine identity and trust settings exist. The owner, an organization admin on the Claude API, would like those defined in Terraform as well.

A single apply at a terminal solves it. The admin signs in with organization scope:

```sh
ant auth login --profile admin --scope org:admin
```

With that login, the Anthropic Terraform provider can create the pipeline's service account, federation issuer, and federation rule together.

The login also changes what later commands use, because `admin` becomes the active profile. Once the setup is applied, the owner switches back:

```sh
ant profile activate default
```